Windmill HR is a listing in the Claude marketplace, found at claude.com/marketplace/plugins/windmill-hr. It connects Claude to Windmill, a performance review platform, and covers four headline jobs: drafting performance reviews, managing 1:1 meetings, sending pulses (pulse surveys) and collecting feedback. The work happens in Windmill, but the user carries it out from inside Claude. The listing's own summary says these tasks can be done "without ever leaving Claude."